**`benign` and `undetermined` in `BetaComplianceReviewPolicyCategory`**

`benign` and `undetermined` are two values of `BetaComplianceReviewPolicyCategory`, which is Anthropic's label for why messages were flagged in the Claude platform's beta Compliance API. `benign` means that the messages were reviewed and found within acceptable use. `undetermined` has a different meaning: the reviewed records do not support a category judgment.